Long or complicated system prompts can lead Claude Opus 4.8 to think more frequently than a developer intends. An instruction like the following can bring the frequency down, and its impact on performance should be measured:

```text
Thinking adds latency and should only be used when it will meaningfully improve answer quality — typically for problems that require multistep reasoning. When in doubt, respond directly.
```

The instruction works because triggering is steerable in adaptive thinking, the mode enabled by `thinking: {type: "adaptive"}`.